**Switch output style in a headless or cloud session?**

*Claude Code. Often on Remote Control or a cloud session. Need to change the output style from there. Possible?*

It is, with the `/output-style [name]` slash command, which Claude Code 2.1.269 added on September 11, 2026. The command both lists output styles and switches between them, and the brackets mark the style name as an optional argument:

```
/output-style [name]
```

The release made it available over Remote Control, in cloud sessions and in other headless sessions, so both of the setups you mention are covered. You need version 2.1.269 or later, and `claude --version` prints the version you have installed.